A crossword-hint service written in Python never returns. Its loop body edits the conversation on every pass, including the pass where Claude has finished and requests no more dictionary lookups.

With the Claude SDK tool runner (beta), editing messages in the loop body takes over message history, and the runner uses your state as given. Make such changes conditional, so that a turn with no tool calls is left untouched and the loop can exit. As a separate bound, pass `max_iterations`:

```python
runner = client.beta.messages.tool_runner(
    model="claude-opus-5-6",
    max_tokens=1024,
    max_iterations=10,
    tools=[lookup_word],
    messages=[{"role": "user", "content": "Five letters, means 'swift'."}],
)
```

TypeScript writes it `max_iterations: 10`. The name is `maxIterations` in C# and PHP, `.maxIterations()` in Java, and `MaxIterations` in Go.